**Q: Most of our Linux machines are ARM these days. I was told we'd have to keep an x86 box around just for the Claude Enterprise MCP tunnel. Are the images really amd64 only?**

They aren't. The images in MCP tunnel release 3.0.0 for Claude Enterprise are built for two platforms, `linux/amd64` and `linux/arm64`. That holds for both images in the release: the proxy image `tunnel-gateway` at `v1.0.0` and the tunnel client image `tunnel-client` at `v0.4.9`. Your 64-bit ARM Linux machines match the `linux/arm64` platform, so image architecture gives you no reason to keep an x86 machine for the tunnel. The setup component is covered as well, because it runs from the `tunnel-gateway` image.